**Weird one. I removed a route from my MCP Tunnels config, ran `helm upgrade --reuse-values`, got no errors, and the route is still there. What did I miss?**

The cause is `--reuse-values`. Helm deep-merges map fields, so deleting a route while relying on that flag fails silently. For the MCP Tunnels chart (private beta), keep one complete values file that lists everything you want deployed, including all entries under `gateway.config.routes`, and upgrade from that file:

```shell
helm upgrade mcp-tunnel \
  oci://us-docker.pkg.dev/anthropic-public-registry/charts/mcp-tunnel \
  --version 0.1.0 \
  -n mcp-tunnel \
  -f values.yaml
```

A route change like this one requires no Tunnels API token.